Claude learns a nonprofit's voice for each audience from the writing samples it is given, so the set should include material for every group addressed: donors, funders, the people served and any others. Three to five pieces are what's called for, and donor letters, grant applications, website pages and newsletters all qualify. They can be attached directly or located by Claude in connected tools, along with an existing style or voice guide when there is one. These are the inputs for /org-voice-guide, a Claude for Nonprofits skill in Claude Cowork.